**A profile with only the preinstalled-programs key**

Suppose an administrator creates a device profile or policy containing a single Claude Desktop key, the one for SSH hosts that have the remote server and Claude Code preinstalled. The device's local configuration continues to apply, yet other behaviors on that device are altered. The recommended arrangement keeps the key beside the organization's other Claude Desktop keys in the machine-level profile or policy. There, the value `true` for `sshHostProgramsPreinstalled` switches the feature on.